A security analyst watches Claude decline to edit `~/.aws/config` on a Linux server and concludes that the file is locked. The session came from Claude Desktop over SSH, signing in to Amazon Bedrock with the server's AWS profile.

What he saw is Claude Code's own check, not a file permission. Claude can read the AWS files, and other programs running as the user can change them. The check has two parts:

* **File tools**: Claude's file-editing tools are blocked for everything under the files' folder, though not for the folders above it.
* **Shell commands**: where Claude Code's sandbox runs, sandboxed commands can't write to the `config` and `credentials` files.

The shell block shouldn't be relied on in a session that can write to their folder, such as one opened in the home directory.